**A private, encrypted database for Claude apps gateway on AWS**

To keep the gateway's store off public addresses and its storage encrypted, the worked AWS example of Claude apps gateway (not a supported production deployment) creates its database with `--no-publicly-accessible --storage-encrypted`. A subnet group confines it to the private subnets listed in `$PRIVATE_SUBNETS`:

```bash
aws rds create-db-subnet-group --db-subnet-group-name claude-gateway-db \
  --db-subnet-group-description "Claude gateway" --subnet-ids $PRIVATE_SUBNETS
```

The class is `db.t4g.micro`, `--allocated-storage` is 20, the master user is `gateway`, and the database name is `claude_gateway`. The result is an Amazon RDS for PostgreSQL 16 instance identified as `claude-gateway-db`.